**Keeping a waiting person in the loop during tool calls**

Picture a developer who hands a Claude agent a bug hunt and then sees nothing while file after file is read. Reminding Claude on every step would send requests that aren't needed, so the better trigger is a run of several consecutive steps with no visible output. At that point the application adds a system message, valid until the next user message, that asks for an update. This is Anthropic's beta quiet-agent reminder pattern on the Claude API, and the message it uses is called a turn-scoped system message.